An interior design app cycles through made-up loading lines such as "measuring the room" while Claude works on a layout. The designer wants the waiting screen to reflect what is really happening.

The Claude API has two betas for this, both used in a stream. Thinking titles show what Claude is working on. They are requested in place of summaries by setting `display` in the `thinking` object:

```json
"display": "titles"
```

Only streaming requests receive titles, and not every thinking block gets one, so the screen needs a fallback for untitled blocks. The second beta is a streamed estimated token count, which shows progress while Claude thinks.

The app can use titles where it wants a description of the work, and the estimated token count where it wants a sign of progress.